**A feature stopped being `active`, and how EFS ends**

*Long-time customer, applied to Anthropic for Enterprise Frontier Safeguards (EFS), fully onboarded. I figured approval was permanent, but `cmek` no longer reads `active`. The other two look fine. Carry on?*

No. For a customer who applied to Anthropic, your platform may use EFS only while `storage`, `cmek` and `human_review_exemption` stay `active`, and one of them no longer is. The scheduled check of those three features on the user profile continues after onboarding for this reason. To end EFS for the customer, move their Claude API traffic.